An accounts payable supervisor hears that the team's new agent proposed a strange resolution for a supplier invoice last week. She wants to see what it did, but the agent has been updated since and nobody knows which version was responsible.

The component built for this is an observability platform, one of seven pieces in the production-ready stack described in Anthropic's article "Don't let infrastructure slow down your agent build." It keeps every transcript, meaning the record of an agent run, and each transcript is recorded with the versions that produced it.

The platform also lets experts read transcripts and say what went wrong. With one in place, the supervisor could open that run, see the versions behind it and point out the error. The article notes that the platform can be used during evaluations or in production.